# Worked example: creating agents and sessions with the `ant` CLI

Agents and sessions are beta resources of the Claude API, so their commands in the `ant` command-line tool start with `beta:`. This walkthrough builds request bodies from a shell.

**Step 1: an agent with two tools.** `--tool` is repeatable, and each use adds one element to the array. `--event` behaves the same way on commands that take it.

```bash
AGENT_ID=$(ant beta:agents create \
  --name "Research Agent" \
  --model '{id: claude-opus-5-6}' \
  --tool '{type: agent_toolset_20260401}' \
  --tool '{type: custom, name: search_docs, description: Search the documentation, input_schema: {type: object, properties: {query: {type: string}}}}' \
  --transform id --raw-output)
```

The last line captures the new ID. `--transform id` selects one field with a GJSON path, and `--raw-output` drops the JSON quotes, so `AGENT_ID` holds a plain string.

**Step 2: an agent with a multiline prompt.** YAML in a heredoc suits text that spans lines. The quotes in `<<'YAML'` stop the shell from expanding variables inside the body.

```bash
ant beta:agents create <<'YAML'
name: Research Agent
model: claude-opus-5-6
system: |
  You are a research assistant. Cite sources for every claim.
tools:
  - type: agent_toolset_20260401
YAML
```

**Step 3: a session.** Here `--environment-id` and `--title` are scalar fields with a flag each. `--agent` is structured, written in the relaxed YAML-like syntax with unquoted keys and unquoted strings. Strict JSON would be accepted too. Substitute your own IDs.

```bash
ant beta:sessions create \
  --agent '{type: agent, id: agent_011CYm1BLqPXpQRk5khsSXrs, version: 1}' \
  --environment-id env_01595EKxaaTTGwwY3kyXdtbs \
  --title "CLI docs test session"
```